`[elapsed 252s]` is the format of the elapsed-time clock that Anthropic tested with Claude Opus 5.5 agents on the Claude API. The number counts whole seconds. A fresh clock is added ahead of every request, the first one included, at the end of the newest `user` message. On the opening request it occupies a text block of its own, following the task. If the message carries tool results, it is appended to the text of the last one after a blank line:

```
<text of the last tool result>

[elapsed 252s]
```